Priya runs the front end for an online furniture shop. She wants support staff to join shoppers in Zoom Cobrowse sessions, and her first idea is to put the Zoom credentials in the page's JavaScript so the browser can create its own login token.

The JWT authentication guide in the `cobrowse-sdk` skill of the partner-built Zoom plugin, in Anthropic's knowledge-work-plugins GitHub repository, rules that design out. It says Cobrowse JWTs, the tokens used to authenticate with the Cobrowse SDK, should be generated server-side using the SDK key and SDK secret. Its first guideline reads: "Never expose SDK secret client-side."

Code shipped to the browser is client-side, so the secret cannot go there. Priya keeps the SDK secret on her backend, generates each JWT on the server from the SDK key and SDK secret, and passes only the finished token to the page.